At a software company, the support channel shouldn't have Claude calling a staging server, but the engineering channels rely on it every day. The admin, Olu, hesitates over the organization's main set of access rules, afraid that one change will break engineering's work.

He is right to hesitate. In Claude Tag (Claude in Slack), a domain block lives in a bundle and covers the channels that the bundle applies to, so a block in a widely shared bundle reaches all of them. To block a domain for only one workspace or channel, Olu adds the block to a bundle that applies only there, in this case one whose **Where it applies** list holds just the support channel. If another bundle allows the same host, he should check the rules for allowed and blocked domains to see which entry wins.